**Q: Passed `--allow-tools Bash` to `claude plugin eval` and the runs are still refused. The error on the progress line stops mid-sentence. Where's the rest?**

The per-run progress line cuts the error short, so read it elsewhere. The full text is in the `NOTES` column of the summary table. If you ran the command with `--json`, it's in the run's `error` field instead.

The complete message tells you which of two Claude Code situations you're in. When the error names a managed setting, it's the case of shell grants being refused on a managed machine. When it names no managed setting, it's the case of shell grants needing a sandbox.